`CLAUDE.md`, the project instruction file for Claude Code, has five kinds of content worth including:

- **Commands** to build, test, lint and run locally. Claude will execute these, so accuracy matters.
- **Conventions** for naming, error handling, file layout and "we use X, not Y" decisions.
- **Architecture in three sentences**: the major pieces and how they communicate.
- **Hard constraints**, such as "never write to the production database from tests" or "do not edit `generated/`."
- **Known gotchas** that every new engineer trips on.